Ren's organization has its own storage set up with Anthropic, and Ren is asked to point one workspace's retained safety-system data at it. Ren also wants to know where that data goes today.

In the Anthropic Terraform provider, `inference_data_privacy.safeguards_storage` on `anthropic_beta_workspace` sets where the data that Anthropic's safeguards systems retain for the Workspace goes. `internal` means no External Storage: the data goes to Anthropic's storage or, on a cloud provider's platform, to that provider's storage. `external` sends it, once the attach takes effect, to the External Storage that `external_storage_id` names. An attach takes effect some time after the apply. Anthropic must have enabled the organization for External Storage first, or the apply fails with a 400.

```terraform
betas = ["efs-2026-10-01"]
inference_data_privacy = {
  safeguards_storage = {
    external = {
      external_storage_id = anthropic_beta_external_storage.example_beta_external_storage.id
    }
  }
}
```